**Replacing a page of screenshots with two commands**

The wiki at a removals company has annotated screenshots showing where to click to prepare a Google Cloud project for its quote-drafting assistant. A developer would like something that colleagues can paste into a terminal.

Claude Models on Google Cloud (Anthropic managed) needs two services on each calling project, and a single gcloud command enables the pair:

```bash
gcloud services enable claude.googleapis.com \
  anthropic-managed-claude.cloudpartnerservices.goog \
  --project=my-project-id
```

A second command confirms the result. Both service names should appear in its output:

```bash
gcloud services list --enabled --project=my-project-id
```

In each command, `my-project-id` is a placeholder for the real project ID. The wiki should note that enabling happens once per project and requires permission to enable services there. Colleagues who prefer clicking can still turn both services on under **APIs & Services** or from the Claude page in the Google Cloud console.